Some developers prepare a JSON schema by hand for Claude's structured outputs (schema-conforming replies) and want no further edits from the SDK. The Claude TypeScript SDK doesn't do that out of the box: `jsonSchemaOutputFormat()` applies the same transformation as `zodOutputFormat()` unless told otherwise. An untouched schema still needs `additionalProperties` set to `false` on every object, and unsupported features return a 400 error. The opt-out is a second argument, `{ transform: false }`.

```typescript
output_config: {
  format: jsonSchemaOutputFormat(schema, { transform: false })
}
```